Something has to tie the request you make in AWS to the steps an admin completes in Anthropic's Verification Portal when setting up zero data retention (ZDR) for customers on Amazon Bedrock. CLI users embed it in a URL, sent as a secret along with the AWS account ID, the target organization and the linking instructions:

```text
https://portal.anthropic.com/partner-login/aws#applicationToken=<application token>
```

Console users copy it after clicking **Generate token** in the flow of the **Zero Data Retention for Platforms** card and paste it into the portal. That value is the application token, which the AWS CLI returns as `applicationToken`.